**Q: Do I need separate TypeScript configs for the server and the UI of an MCP App, or can one file handle both?**

One `tsconfig.json` handles both in a manually set up MCP App:

```json
{
  "compilerOptions": {
    "target": "ES2022",
    "module": "ESNext",
    "moduleResolution": "bundler",
    "strict": true,
    "esModuleInterop": true,
    "skipLibCheck": true,
    "outDir": "dist"
  },
  "include": ["*.ts", "src/**/*.ts"]
}
```

The `include` array is what covers both halves. The pattern `*.ts` matches the server code in the project root, and `src/**/*.ts` matches the UI code in `src/`. The configuration targets modern JavaScript (`ES2022`) and uses ESNext modules with bundler resolution, a combination that works well with Vite. It also turns on `strict`, `esModuleInterop` and `skipLibCheck`, and sets `dist` as the output directory.